**Q: Which US states does the Commercial Counsel plugin call out for auto-renewal rules when it reviews a subscription agreement?**

Three are named. The jurisdiction delta check in the saas-msa-review skill of Anthropic's claude-for-legal repository, a step that tests playbook positions against the contract's actual governing law, lists California, New York (GBL §527-a) and Illinois (815 ILCS 601) as having auto-renewal statutes with specific consumer/B2B notice requirements. It adds that other states vary. The entry is marked `[jurisdiction — verify]`, so the point needs checking, and Claude is told to flag any conflict between the playbook's position and the law governing the SaaS contract.